The pushed authorization request (PAR) endpoint, `https://auth.claude.com/v1/oauth/par`, receives the authorization request for a billing connection in Claude Platform OAuth (beta). The body combines client authentication with the authorization parameters. `scope` is either `billing:attribution` or `billing:attribution offline_access`.

```json
{
  "client_id": "<your client ID>",
  "client_assertion_type": "urn:ietf:params:oauth:client-assertion-type:jwt-bearer",
  "client_assertion": "<JWT from your identity provider>",
  "response_type": "code",
  "redirect_uri": "<registered redirect URI>",
  "scope": "billing:attribution offline_access",
  "state": "<random single-use value>",
  "code_challenge": "<PKCE challenge>",
  "code_challenge_method": "S256",
  "connection_type": "organization_shared",
  "connection_auth_target": "platform",
  "user_profile_id": "<user profile ID>"
}
```